**Q: Nervous about side effects. If I put the refusal fallback middleware on a shared Claude client, will it interfere with our other API calls or hide failures?**

A: Its reach is narrow. The client-side refusal fallback middleware (beta) acts only on Create a Message calls made through the SDK's beta namespace, in both their streaming and non-streaming forms. Any other call on that client passes through untouched, including message calls made outside the beta namespace.

Failures on the first request aren't hidden either. The middleware retries only when a response has `stop_reason: "refusal"`. If the first request produces an error, it comes back to your code as usual, with no attempt on a fallback model. The practical consequence runs the other way: calls you want covered must go through the beta namespace.